**A service account was archived outside Terraform: warning or error?**

The outcome depends on the credential that the Anthropic Terraform provider uses. For most objects deleted or archived outside Terraform, the following plan reports that the object has disappeared and offers to re-create it. Service accounts, workspace service accounts, and federation resources get that treatment too, except under a federation profile or a login that lacks one OAuth scope. Such a credential receives an error instead, and the missing scope is `org:admin`.